Ahead of festival season, an engineer on an event-ticketing FAQ bot writes a load test. The quickest setup reuses the profile ID of the largest venue, which pays for its own AI usage, and the Claude API accepts every call without complaint.

Acceptance doesn't make the charge permitted. Linked billing, a beta feature of Claude Platform OAuth, may be used only for usage that the customer directs, meaning Claude usage that the customer and its users cause in the product. A load test is the operator's own usage, as are evaluations and work done for other customers. The Claude API can't check this, so the responsibility sits with the company running the app. The test should be sent as requests that the company pays for, with `bill_to` set to `self` or with no `billing_policy` in the body.